# Worked Example: Retiring a Helm-Deployed MCP Tunnel

A team has finished a project that used an MCP tunnel on Claude Platform, a research preview feature that requires an access request. The tunnel stack (the deployed components, such as the proxy and cloudflared) runs on Kubernetes as the Helm release `mcp-tunnel` in the namespace `mcp-tunnel`. Nothing was breached; the team wants the tunnel decommissioned and all stored credentials removed. Claude Enterprise has its own removal steps, but this team is on Claude Platform, where the job has three parts.

First, an engineer stops the stack:

```bash
helm uninstall mcp-tunnel -n mcp-tunnel
```

Next, she opens the Claude Console, finds the tunnel in the **MCP tunnels** list and archives it. From that point the tunnel token is invalid and the domain is detached.

The last part is deleting stored credentials, and the engineer cannot recall how the tunnel was first set up. The two setup paths leave different Kubernetes Secrets behind. With programmatic access, the setup component created one Secret carrying the release name, here `mcp-tunnel`. Without programmatic access, whoever installed it created `mcp-tunnel-token` and `mcp-tunnel-cert` by hand. A single command names all three and removes whichever are present:

```bash
kubectl -n mcp-tunnel delete secret \
  mcp-tunnel mcp-tunnel-token mcp-tunnel-cert \
  --ignore-not-found
```

Because of `--ignore-not-found`, she can run it without first working out which path was taken. With the stack stopped, the tunnel archived and the Secrets deleted, the teardown is complete.